`add_tool()` on the `MessageCreateParams` builder attaches a tool to a Claude API request in the Anthropic Rust SDK (beta). The tool's input can be a Rust struct that derives `serde::Deserialize` and `schemars::JsonSchema`. `Tool::for_type` turns that struct into a named tool, with `schemars` producing the JSON schema from the type and its doc comments, so no schema is written by hand.

```rust
#[derive(serde::Deserialize, schemars::JsonSchema)]
struct GetWeather {
    /// The city to look up
    city: String,
}

let tool = Tool::for_type::<GetWeather>("get_weather").description("Get the weather in a city");
let params = MessageCreateParams::builder()
    .model(Model::ClaudeOpus5_6)
    .max_tokens(1024)
    .add_tool(tool)
    .messages([MessageParam::user("What's the weather in Paris?")])
    .build();
```